An explicit breakpoint outperforms automatic caching alone in two Claude API situations: many independent conversations share a static prefix, or layers of the prefix change at different rates. Automatic prompt caching amortizes only within one conversation, and in some cases it is a pure surcharge when used by itself. Anthropic's cookbook includes a worked example in which one explicit breakpoint on the static system prefix roughly halved cost per task across a queue of independent tasks.